Once a C++/CLI wrapper has been disposed, its finalizer has no more work to do, so the Zoom plugin's Windows Video SDK guide ends disposal with `GC::SuppressFinalize(this)`. Two steps come before that call: the finalizer logic is invoked directly as `this->!ManagedWrapper()`, and the `m_disposed` flag becomes true. All three steps run only when `m_disposed` was still false, and they make up the body of the destructor, `~ManagedWrapper()`.

```cpp
if (!m_disposed) {
    this->!ManagedWrapper();
    m_disposed = true;
    GC::SuppressFinalize(this);
}
```